**Q: We run Claude Code through Amazon Bedrock. Which model writes the one-line summaries in agent view, and who bills us for them?**

On a third-party provider or gateway, the row summaries in agent view (`claude agents`, research preview) use the model you set in the `ANTHROPIC_DEFAULT_HAIKU_MODEL` environment variable. If you leave it unset, they use your provider's model for background tasks. That fallback applies to Amazon Bedrock, Google Cloud's Agent Platform, Microsoft Foundry, and gateways.

Billing follows your normal provider. The summary written at the end of a turn is one short request, and so is each rewrite during a long turn. Both are billed and handled under the same data usage terms as the session itself.